An advisor's Schwab login may lack entitlement to cost-basis data. For that case the Claude for Financial Advisors plugin bars Claude from deriving a gain, cost or holding period out of positions or transactions. The fields for gains, lots, holding periods and cost basis are marked as not available, and the tool's error is quoted. The sign of the situation is that other tools keep answering while the cost-basis preference, realized gain, tax lot and unrealized gain tools return `401 Unauthorized`.